Modify Your Claude Code Desktop by MakeBox comes from MakeBox AI. The Claude marketplace files it under the category Claude settings and shows its developer tier as Verified. According to the marketplace, Verified plugins come from developers whose identity Anthropic has verified, so the tier describes a check on who the developer is.